To get a quick pulse on a business without opening each system, an owner can have Claude gather the numbers into one page readable in a minute. Claude looks in email for urgent items, the calendar for the week's schedule, the CRM for pipeline, the payment processor for how sales are trending, and the accounting tool for cash and receivables. It covers whichever of these tools are connected. The skill that directs this work is /monday-brief, part of the Claude for Small Business plugin.